**`cannot_sign_out_owner`**

`cannot_sign_out_owner` is a `403` error code from the Claude API's beta Sign Out User endpoint, `POST /v1/organizations/users/{user_id}/sign_out`. It means the member is an owner or has owner permissions, and the API key or token used for the request cannot sign them out. In a Claude Enterprise organization, an API key with the `write:members` scope can sign out such a member. The primary owner is the exception, since no key or token can sign that person out.